**Q: What does the competitive-brief skill in Anthropic's Marketing plugin actually produce?**

It produces a structured competitive analysis. The skill, which is part of the Marketing plugin in Anthropic's knowledge-work-plugins GitHub repository, has Claude research the competitors you name and then compare them on four fronts: positioning, messaging, content strategy and market presence. The result is a positioning and messaging comparison that also identifies content gaps, opportunities and threats. The Marketing plugin is primarily designed for Cowork, Anthropic's agentic desktop application, though it also works in Claude Code, and the skill sits alongside others for drafting content, planning campaigns and reviewing brand voice.